**Q: The model-blocking hook I found uses `jq` and shell syntax. What's the Windows way to do it in Claude Code?**

Run a PowerShell script from a PreModelSwitch command hook, which fires before a requested model switch and needs Claude Code v2.1.251 or later:

```json
{
  "hooks": {
    "PreModelSwitch": [
      {
        "matcher": "claude-opus-4-6",
        "hooks": [
          {
            "type": "command",
            "command": "powershell.exe",
            "args": ["-NoProfile", "-ExecutionPolicy", "Bypass", "-File", "${CLAUDE_PROJECT_DIR}/.claude/hooks/block-opus-46.ps1"]
          }
        ]
      }
    ]
  }
}
```

Save this as `.claude/hooks/block-opus-46.ps1` in the project:

```powershell
$hookInput = $null
try { $hookInput = [Console]::In.ReadToEnd() | ConvertFrom-Json -ErrorAction Stop } catch {}
if ($null -eq $hookInput) {
  [Console]::Error.WriteLine("Blocked: can't read hook input")
  exit 2
}

if ($hookInput.to_model -match 'opus-4-6') {
  [Console]::Error.WriteLine('Opus 4.6 is retired for this project. Use a newer model.')
  exit 2
}
exit 0
```

The script refuses the switch with exit code 2 when the input is unreadable or `to_model` matches `opus-4-6`, and otherwise exits 0.